**Q: My understanding is that Claude is supposed to check with me before it creates a segment from a Common Room report. Have I got that right?**

You have. The manager-report skill in the Common Room plugin tells Claude to ask before creating a segment, showing the name, the record type and the count. It also has Claude check with `commonroom_list_objects` for an existing segment of that name.

Once the segment is built, Claude reports what was added and anything that was rejected, with the reason. It then offers a next step through the plugin's contact-actions skill: enrolling the segment's contacts or adding them to a call list.